**Bundles managed in claude.ai (Claude Tag API, beta)**

Not every Bundle, the resource that holds domains and repository access in Claude Tag, is open to API changes. Where claude.ai manages a Bundle, the beta Claude Tag organization API refuses to modify it and responds with status 400. This is a separate case from a Bundle with an attachment the API cannot edit, which has its own code, `bundle_attachment_not_supported`. The code for a Bundle managed in claude.ai is `bundle_on_call`.

```
error_code: "bundle_on_call"
```